To find out which thread in a Claude Code project is consuming the most tokens, or how much the coordinating conversation itself used, you need the project's token breakdown. The figures are listed per thread, with the project conversation's share shown as well. Open **Project settings** and select **Usage** to see them. Projects, where Claude runs your tasks as parallel threads, is a public beta feature on Pro, Max, Ultra, Team, and Enterprise plans.